Six editors work the night desk of a news website on Claude Enterprise. A developer builds a shift recap of their cloud conversations with Claude and notices that the threads begun by mentioning Claude in Slack are absent once she narrows the list to those six people.

The Compliance API's remote session list accepts 1–10 `user_ids[]` values, taken from the List organization users endpoint:

```bash
curl --fail-with-body -sS -G \
  "https://api.anthropic.com/v1/compliance/apps/sessions/remote" \
  -H "x-api-key: $ANTHROPIC_COMPLIANCE_ACCESS_KEY" \
  -H "anthropic-version: 2026-10-21" \
  --data-urlencode "user_ids[]=user_01WxYzAbCdEfGhJkMnPqRsTu"
```

This filter matches the session's owning user. An agent-owned session has no owning user, so such sessions, including agent-owned Claude Tag sessions, drop out whenever `user_ids[]` is set. To see them, she lists without the filter and reads `started_by_user`, which names the human who started the session when one is recorded. The key needs the `read:compliance_user_data` scope.